Trap 5 of the QuickBooks report traps file in Anthropic's Small Business plugin sets a check that comes before any reasoning from a product breakdown. A skill totals the breakdown and compares it with income for the same period. If it covers materially less than the profit-and-loss report (P&L), the skill states the share before its first conclusion. The file's sample wording is: "Product-level detail covers USD 36,588 of the quarter's USD 971,794 — about 4%. These rankings describe the wholesale line only, not the business."